A contractor's laptop at an interior-design visualization firm still has Terraform 1.5, and the Google Cloud project she was offered is a sandbox that a script wipes every Friday.

Neither meets the requirements for customer-owned storage on Google Cloud Storage, the Enterprise Frontier Safeguards (beta) feature that keeps a workspace's Sealed Safety Data in a bucket in your own cloud account. Setup calls for two tools, Terraform 1.9 or later and the Google Cloud CLI. It also calls for a Google Cloud project where no automation removes custom roles, grants, or buckets.

She upgrades Terraform to at least 1.9, installs the Google Cloud CLI, and asks for a project outside the Friday wipe. Terraform is needed on both setup paths, because the bucket is created with it whether she connects through the Claude Console or the Admin API.